Asking a business owner for one missing number takes five seconds. A fabricated price, such as USD 4,200 for controls integration, costs more: the owner has to spot it, distrust it and replace it, and may miss it entirely. For that reason, when no past job matches a line, the proposal-builder skill in Anthropic's small-business plugin instructs Claude to leave a blank in place of the price, state specifically what it needs from the owner and finish pricing everything else.